**I always thought an approval request froze the entire session. Is that still true once async tools are involved in Claude Managed Agents?**

No. The familiar pattern under the `always_ask` permission policy is that the session emits `session.status_idle` with `stop_reason.type: requires_action` and pauses until you send a `user.tool_confirmation` event. With async tools, only the call that asks for confirmation waits, and the `session.status_idle` event might not come at all.

Approval logic therefore can't depend on the idle event as its signal. Look at the tool-use events themselves: one whose `evaluated_permission` is `"ask"` is the kind that accepts a confirmation, and you answer it with a `user.tool_confirmation` whose `tool_use_id` is that event's `sevt_...` ID.